A user interface that shows thinking summaries will receive nothing from a thinking block until that block is finished when it runs on Claude Opus 5.6 or Claude Sonnet 5.6. On these models, that is how `display: "summarized"` behaves in the Claude API. A second behavior affects applications that rely on structured outputs or on strict tools: with either model, generation can halt, and the name of that stop is `schema_enforcement_failed`.